**Does the Anthropic Terraform provider's review process ever let a breaking change through without blocking it?**

Yes, in two cases. The REVIEW.md file in anthropics/terraform-provider-anthropic treats the base branch as released and normally makes every break a blocking finding, but it excuses two kinds of change: an error moved from apply to plan, and a break that comes with a state migration. Neither is automatic. Each case has conditions, and the pull request has to show that they hold. If a condition is not met, or is not shown, the change is handled as a break like any other. The same goes for any part of the change that reaches further than its case covers.